**Code review question: a teammate changed `output_format={"type": "json_schema", ...}` to `output_config` in our Claude API call while moving to `anthropic` Python 1.x. Was that necessary, and is it the best form?**

It was necessary. In 1.x of the `anthropic` Python SDK, `client.beta.messages.create()` has no `output_format` parameter, so a JSON schema dict goes under the `format` key of `output_config`. If the call already passes `output_config` (for `effort`, say), merge `format` into that dict.

```python
# 0.x
client.beta.messages.create(..., output_format={"type": "json_schema", "schema": Order.model_json_schema()})

# 1.x
client.beta.messages.create(..., output_config={"format": {"type": "json_schema", "schema": Order.model_json_schema()}})
```

When the schema comes from a Pydantic class such as `Order`, the `parse()` helper is usually the better choice. It takes the class itself:

```python
client.beta.messages.parse(..., output_format=Order)
```